**Q: Can an installed plugin set `NODE_OPTIONS` or `LD_PRELOAD` under Claude Code's sec-default?**

No. sec-default, the security mod built into Claude Code for organizations, pins ten variables on every build because they can load code into a child process that the engine starts. They are `LD_PRELOAD`, `LD_LIBRARY_PATH`, `LD_AUDIT`, `DYLD_INSERT_LIBRARIES`, `DYLD_LIBRARY_PATH`, `DYLD_FRAMEWORK_PATH`, `BASH_ENV`, `ENV`, `ZDOTDIR` and `NODE_OPTIONS`. Pinning applies at the `env.set` event. A caller in the `user` tier, where the plugins a person installs sit, is refused by name when it tries to set or unset any of them. A built-in's write to one continues past the user tier.